**Changing a file-defined agent's system prompt**

To revise the system prompt of a Managed Agents agent kept in `agents/summarizer.md`, change the Markdown body of that file and sync again. The result is a new agent version. A resource that references the agent, such as a deployment containing `agent: ../agents/summarizer.md`, needs no second pass, since it is brought up to date within the one run. The same edit-and-rerun routine applies to the other file-managed resource kinds, and the Anthropic CLI command for it is `ant apply`.